**Worked example: targeted fixes with the UI5 Modernization plugin**

Suppose a developer maintains an OpenUI5 application and wants to address specific problems one at a time. The UI5 Modernization plugin, a toolkit for modernizing SAPUI5 and OpenUI5 apps, allows this: for targeted fixes, its skills can be invoked individually. The order below is only an illustration.

The developer starts with global namespace elimination, which two skills cover:

```
/fix-js-globals
/fix-xml-globals
```

Deprecated controls come next, and one skill handles their replacement:

```
/fix-deprecated-controls
```

For module dependency resolution, there is another pair:

```
/fix-cyclic-deps
/fix-pseudo-modules
```

Manifest and component modernization is also split across two skills:

```
/fix-manifest-json
/fix-component-async
```

Two more items remain on the developer's list. The first command below handles CSP compliance, and the second handles bootstrap parameter updates:

```
/fix-csp-compliance
/fix-bootstrap-params
```

Not every individually invoked skill begins with `/fix-`. The plugin's listing names `/modernize-test-starter` as an example for targeted fixes, next to `/fix-deprecated-controls`, `/fix-js-globals` and `/fix-csp-compliance`.

Finally, this application has an FLP Sandbox configuration. The plugin modernizes those configurations separately, so the developer runs the dedicated command:

```
/modernize-flp-sandbox
```